**Placing users in a Zoom Contact Center region**

To put users into a region with the Zoom Contact Center API, send POST to `/contact_center/regions/{regionId}/users`, replacing `{regionId}` with the region's ID. Checking which users a region has uses the identical path with GET instead. The assignment operation is named `AssignUsersToARegion`, and the listing operation's ID is written `ListRegion'sUsers`, apostrophe included. Both requests go to the base URL `https://api.zoom.us/v2`.